# Troubleshooting: common faults in Agent Skill content

An Agent Skill gives Claude task instructions through a `SKILL.md` file. The entries below match faults that an author may find in those instructions to the authoring practice that addresses each one.

**The Skill's guidance was right when written and is now wrong.**
Look for statements tied to the calendar, for example "If you're doing this before August 2025, use the old API. After August 2025, use the new API." Content like this expires and does not belong in a Skill. Replace it with a direct statement of what to do now.

**Notes about a deprecated approach crowd the main instructions.**
Separate the two. The present approach goes under a "Current method" heading. Legacy details go under "Old patterns," where they can sit in a collapsible block that begins `<details>` and `<summary>Legacy v1 API (deprecated 2025-08)</summary>`. The history is preserved and the main content stays clear.

**The Skill describes an output style, but the description leaves tone and detail unclear.**
Add several input/output pairs and close with a one-line rule. A commit-message Skill can show the input "Added user authentication with JWT tokens" producing `feat(auth): implement JWT-based authentication`, followed by the detail line "Add login endpoint and token validation middleware". After the pairs it states: "Follow this style: type(scope): brief description, then detailed explanation."

**Errors turn up only in the finished output.**
Check whether the Skill includes a feedback loop, which is a cycle of running a validator, fixing the errors and repeating. The validator can be a script or a reference document that Claude compares its work against. Adding the loop catches errors early and greatly improves output quality.